Seeing which versions exist for the first listed Claude Managed Agents agent (beta), and when each was created, takes two commands in Anthropic's `ant` CLI. Step one stores a single agent ID using `--transform id -r` and `--max-items 1`. Step two hands that ID to `ant beta:agents:versions list`, where the transform `'{version,created_at}'` picks the fields and `--format jsonl` sets the output format.

```sh
FIRST=$(ant beta:agents list --transform id -r --max-items 1)
ant beta:agents:versions list --agent-id "$FIRST" --transform '{version,created_at}' --format jsonl
```